**`multiagent.coordinator` in `anthropic_beta_bedrock_agent`**

`multiagent` is the orchestration block of `anthropic_beta_bedrock_agent`, the Anthropic Terraform provider's resource for a Managed Agents agent on Amazon Bedrock, and it requires a `coordinator` attribute. The coordinator's optional `agents` list has 1–20 entries and names the agents that the coordinator may spawn as session threads. An entry is an agent ID string, a versioned `{"type":"agent","id","version"}` reference, or `{"type":"self"}`, which allows recursive self-invocation.

```terraform
multiagent = { coordinator = { agents = [{ self = {} }] } }
```